A platform team at a game studio already runs its own proxy in front of Google Cloud's AI services, and Kenji wants Claude in Excel to go through it like the studio's other tools. He assumes every Google address can then come off the firewall, which is only partly right.

The Vertex AI direct path of the Claude for M365 add-in can run through an organization's own gateway or proxy, which is set in `gcp_base_url`. Kenji sets it to the studio's proxy and adds that URL to the network allowlist. Connections made while `gcp_base_url` is set do not call `aiplatform.googleapis.com` or `<region>-aiplatform.googleapis.com`. Google sign-in is unchanged, however: it still uses `accounts.google.com` and `oauth2.googleapis.com`, so those two domains stay open along with the always-required third-party (3P) domains.